**What's the hands-on security exercise for Launch stage founders, and what should I have at the end of it?**

The exercise in the Launch stage chapter of Anthropic's Founder's Playbook has two steps and two deliverables. First, you run a Claude Code security and compliance scan against the specific frameworks your target market requires. Second, you give the scan's output to Claude and ask it to produce two things. One is a prioritized security remediation sequence, which puts the needed fixes in order. The other is a list of the documentation and controls you will need to produce to satisfy a compliance review from a prospective enterprise buyer.